**Q: I use an app from another company that runs on Anthropic's commercial services. Which privacy policy tells me how my data is handled, Anthropic's or theirs?**

Look at the company's policies. Where Anthropic acts as a data processor, meaning it processes personal data on behalf of a commercial customer using Anthropic's Commercial Services, Anthropic's Privacy Policy does not apply.

In that arrangement the commercial customer is the controller. So if the app's maker is an Anthropic commercial customer and Anthropic handles your personal data on its behalf, that company's own policies are where you can find out more about how your personal data is handled.